A tech lead named Arjun has two multi-agent routines worth keeping in Claude Code: a release check for his whole team and a research helper he wants for himself in every repository.

Both are dynamic workflows, scripts that orchestrate many subagents (on paid plans, API access and supported cloud platforms; Pro users switch them on in `/config`). The save dialog, opened with `s` from `/workflows`, offers two locations:

* `.claude/workflows/` in the project is shared with everyone who clones the repo, which suits the release check.
* `~/.claude/workflows/` in the home directory works in every project and only he sees it, which suits the helper. With `CLAUDE_CONFIG_DIR` set, this location is the `workflows/` directory under that path.

Arjun should choose names with care: when a project workflow and a personal workflow share one, the project workflow is the one that runs.